Marcus manages operations for a small sports media company that runs much of its business on beehiiv. Before linking an assistant to the account, he asks whether it would see only the newsletters or also the audio shows, audience groups and revenue figures.

The beehiiv connector's listing in the Claude marketplace on claude.com answers him. It says Claude can plug directly into a beehiiv workspace and "has access to your entire beehiiv ecosystem, from podcasts and automations to segments, products, monetization data, and more." By the listing's account, the reach extends well beyond posts.

The listing also gives the purpose of that access: "deeper insights and more tactical support for your business," and streamlined operations so that users can "spend more time on the work that matters." These are the listing's own claims. Marcus can install the connector with the "Add to Claude" button.